**I've been asked to write a runbook for changing our Claude organization's IP allowlist by API. What belongs in it?**

Three steps, using the beta Admin API (header `anthropic-beta: admin-ip-allowlist-2026-10-22`):

1. Read the current list with `GET /v1/organizations/ip_allowlist`.
2. Send `POST /v1/organizations/ip_allowlist` with the complete new list and the `ip_ranges_version` value from that read. Ranges that you leave out are removed.
3. Wait for the change to apply, watch your applications for 403 responses, and add any address that you missed.

Give the runbook one exception. When you're replacing a range that is in use, these steps aren't the right ones: follow the separate procedure for moving traffic to a new range.